Felix's plugin repository is private, and his platform team has a helper program for reaching it. He added the program's path to the Claude Desktop on 3P marketplace entry but left the authentication setting at `"userGit"`.

In a plugin marketplace entry, `credentialKind` sets how Claude Desktop authenticates to the marketplace. Its values include `"userGit"`, `"inferenceCredential"`, and `"credentialHelper"`. A separate field, `credentialHelper`, holds the path of the helper. That field is required when `credentialKind` is `"credentialHelper"`, and it is valid only then. Felix's combination isn't valid, so he changes the kind to match:

```json
{
  "source": "github",
  "repo": "acme-corp/claude-plugins",
  "credentialKind": "credentialHelper",
  "credentialHelper": "/path/to/helper"
}
```

If he later returns to `"userGit"`, he removes the `credentialHelper` field. An entry with `"userGit"` also needs Git installed on each device, including on Claude Desktop 20.12914.0 or later.